**Q: I'm a bit nervous about letting Claude loose on live campaigns. My understanding is that OG Ads Manager shows me what it's going to do before it edits anything. Have I got that right?**

Yes, for changes. The Claude marketplace listing for the OG Ads Manager plugin states: "Every change to an ad account, a website or public content returns a preview first and applies only after you confirm." Three kinds of action are exempt, according to the listing: connection links, support reports and data reads run without a preview. So reading data from an account happens without that step, while an edit to an ad account, a site or public content waits for your confirmation.